The intake form that a clinic supplies during the legal-clinic plugin's `cold-start-interview` (anthropics/claude-for-legal) becomes the backbone of `/client-intake`, the command that walks a student through intake on a new case. Its value lies in the practice-area-specific fields it contains. When a clinic keeps separate forms for different practice areas, such as immigration and housing, the skill tells Claude to take all of them. Alongside the form, the interview asks for a scrubbed example case file if one exists, which shows what a well-documented case looks like in that clinic.